**Q: Building a settings screen with a thinking toggle and an effort dropdown for the Claude API. Are there combinations I should gray out?**

Yes. For Claude Opus 5, Claude Sonnet 5.5 and Claude Haiku 5.5, gray out `xhigh` and `max` whenever the toggle is off. Those models don't support either level of `output_config.effort` without thinking, and the request fails with a 400 `invalid_request_error`:

```text
output_config.effort '{level}' is not supported when thinking is disabled on this model. Use effort 'high' or below, or enable thinking.
```

"Off" here means `"disabled"` on Claude Opus 5 and Claude Haiku 5.5, and `"between_tools"` on Claude Sonnet 5.5. A user who picks one of the two top levels needs adaptive thinking instead, which your code gets by leaving out `thinking` or sending `{"type": "adaptive"}`.